**Session-level `usage` and advisor tokens in Claude Managed Agents**

The session-level `usage` aggregate in Claude Managed Agents (beta `managed-agents-2026-04-01`) reports totals for a session and has a `list_cost` of its own. When the agent has an advisor, a stronger model that the working model consults mid-turn, the aggregate already counts the advisor's tokens. Those tokens are an extra charge, billed in addition to what the primary thread uses. The session's `list_cost` is thus a total with the advisor cost inside it.